`design_project_updated` is a Compliance API activity, listed by `GET /v1/compliance/activities`, that records an update to a Claude Design project's metadata. Its optional `updated_fields` array names the fields that changed, for example "name", "description", "project_type" or "design_systems". Its `project_type` field gives the type after the update ("project", "template" or "design_system") and is present only when the update changed the type. An excerpt with other fields omitted:

```json
{
  "type": "design_project_updated",
  "design_project_id": "design_proj_01HX...",
  "project_type": "template",
  "updated_fields": ["project_type"]
}
```